**Which addresses will the MCP tunnel proxy in Claude Enterprise connect to out of the box? Our identity provider may fall outside them.**

The default allowed ranges are the RFC 1918 private ranges. If your OAuth authorization server's address is outside them, add the narrowest range that covers it to `upstream.allowed_ips`. With the Helm chart, the key sits under `gateway.config` in your chart values. On Docker Compose, it's in `config/mcp-proxy.yaml`.

Once you set the list, it replaces the default, and every route on the tunnel shares it. List the ranges that your other servers use alongside the new one. If an `upstream` key already exists, put `allowed_ips` inside it.